Scores for a podcast show-notes writer shifted between two `/claude-api hillclimb` rounds, and the runner raised no warning. The developer later recalls upgrading his interpreter that afternoon and editing a scoring helper file. He had assumed that any change to the test setup would halt the run.

The eval scaffold's harness-integrity gate, which stops a run when hashed harness files differ from the approved state, has a limited reach. It hashes the runner, any lockfile beside it or in the directory it is run from, and the files in `_state.json.harness_paths`. It does not cover `node_modules/`, interpreter or SDK versions, or any other file not listed in `harness_paths`. His interpreter upgrade was outside the gate, and so was the unlisted helper. Listing the helper in `harness_paths` brings it into the hash, while version changes remain undetected.